The MCP Progressive Disclosure Working Group deals with organizing Model Context Protocol (MCP) primitives (Tools, Resources, Prompts, Tasks), not with organizing MCP servers themselves. Server organization is beyond its scope. Decisions on server discovery and on the registry schema belong to the Registry WG (working group), and the Skills Over MCP WG contributes the requirements for skill distribution.